**I thought WAM comes with Windows. Why would Claude Desktop on 3P report "The OS identity broker is unavailable" on a Windows PC?**

Web Account Manager (WAM) does ship with Windows 10 and later, and it is the OS identity broker that Claude Desktop on 3P uses for brokered Microsoft Entra sign-in on Windows. This error, however, means the device doesn't meet the preparation requirements for the broker. The thing to confirm on Windows is the machine's status in Microsoft Entra: it should be either Entra joined or Entra registered.

For more detail, WAM events appear in Event Viewer under **Applications and Services Logs → Microsoft → Windows → AAD → Operational**.